Under-specification and over-specification are the two opposite ways in which the specification of an eval case can fail. An under-specified case leaves something required unstated, such as an output, a filename or a format. An over-specified case turns the prompt into a step-by-step recipe, so the model has nothing left to decide. Look for both when reading cases closely during an eval audit.